**Lab exercise: send three support tickets as one Message Batch in Python**

*Goal.* Use the Anthropic Python SDK to submit several tickets to Claude Opus 5.6 (`claude-opus-5-6`) through the Message Batches API, which processes them asynchronously.

*Background.* A batch is a list of requests to create a Message, supplied as `requests`. A request pairs a `custom_id`, its unique label, with `params`, the standard Messages API parameters. The SDK represents the pair as `Request`, from `anthropic.types.messages.batch_create_params`, and the parameters as `MessageCreateParamsNonStreaming`, from `anthropic.types.message_create_params`.

```python
import anthropic
from anthropic.types.message_create_params import MessageCreateParamsNonStreaming
from anthropic.types.messages.batch_create_params import Request

client = anthropic.Anthropic()

tickets = {
    "ticket-101": "My export never finishes.",
    "ticket-102": "How do I rename a project?",
    "ticket-103": "The invoice total looks wrong.",
}

message_batch = client.messages.batches.create(
    requests=[
        Request(
            custom_id=ticket_id,
            params=MessageCreateParamsNonStreaming(
                model="claude-opus-5-6",
                max_tokens=1024,
                messages=[{"role": "user", "content": f"Categorize: {text}"}],
            ),
        )
        for ticket_id, text in tickets.items()
    ]
)

print(message_batch)
```

*What you should see.* The printed object has `type` `"message_batch"`, an `id` in the style of `msgbatch_01HkcTjaV5uDC8jWR4ZsDV8d`, and `processing_status` `"in_progress"`. It carries `created_at` and `expires_at` timestamps, while `results_url`, `ended_at` and `cancel_initiated_at` are still `null`.

*Follow-up question.* Could the keys be `ticket #101` or `tickets/101`? They could not. A `custom_id` allows only alphanumeric characters, hyphens and underscores, and its length must fall between 1 and 64 characters, as expressed by `^[a-zA-Z0-9_-]{1,64}$`. The space, the `#` and the slash all break that pattern, whereas `ticket_101` satisfies it. Dictionary keys also guarantee the required uniqueness here.